An Owner on a Claude Team plan who is connecting OneLogin for single sign-on will reach a step about enabling SCIM provisioning with a SCIM Base URL and Bearer Token. That step should be skipped, because SCIM is offered only to Enterprise plans and eligible Console organizations. A Team plan still has a way to provision people in Claude: it can use JIT (just-in-time) provisioning instead.